A veterinary scheduling company ranks its coding-agent options by what one try costs, but only tries that pass are worth anything to it. The more useful figure is cost per passed attempt, and Anthropic reported it for an internal benchmark of 134 repository coding tasks, run on Claude Managed Agents from October 21 to 23, 2026:

- Claude Opus 5.5 alone at `low` effort: $2.92 USD
- Claude Opus 5.5 at `medium` with Claude Haiku 5.5 subagents and a delegation prompt: $4.81 USD
- The same pairing with no added prompt: $4.86 USD
- Claude Opus 5.5 alone at `medium`: $6.63 USD

Effort is the setting that trades intelligence for latency and cost within one model. Lowering it to `low` gave the cheapest passes, but also the fewest: 63.0% of attempts passed, against 72.1% at `medium`. These are token costs and exclude session runtime.